**Q: I assume the `full` tier of the knowledge-wiki quickstart is just `core` plus everything else. What are the other tiers for?**

That assumption is off: `full` has all 42 deal-window filings, but it leaves out the FY2022 annual report that `core` includes. Besides the default `core` tier, the quickstart in anthropics/claude-quickstarts offers four corpus tiers:

- `quickstart`: 8 short deal-window filings, meant for a first look at the mechanics.
- `mini`: 26 of the smaller deal-window filings, giving more documents but less text than `core`.
- `standard`: 37 filings, described as the larger room.
- `full`: every filing in the deal window, 42 in all.

Only `core` has a recorded run, and the demo questions and measured comparison are written for it rather than for these four.